A logistics company has two engineering groups, one on Amazon Bedrock and one on Google Cloud's Agent Platform. Tobias, who administers both, wants each group to see the same Sonnet model and plans to paste one model list into both setups.

In Claude Desktop on third-party (3P), the `inferenceModels` key lists the models that the picker offers. Each entry must be the exact model ID that the provider expects, and that ID can differ between providers, so Tobias writes two lists. For Amazon Bedrock:

```json
{
  "inferenceModels": ["us.anthropic.claude-sonnet-5"]
}
```

For Google Cloud's Agent Platform:

```json
{
  "inferenceModels": ["claude-sonnet-5"]
}
```

Whenever he adds another model to either list, he uses the ID in the form that group's provider expects.